Before writing any service code, a hobbyist with a folder of model-railway layout files wants to see a Claude agent work on them on his own Linux box.

The `ant` CLI includes a ready-made worker for self-hosted Claude Managed Agents. After creating an environment with `config: {type: "self_hosted"}`, generating its environment key on the environment's Console page, and installing the CLI, he needs two lines:

```sh
export ANTHROPIC_ENVIRONMENT_KEY=sk-ant-oat01-...
ant beta:worker poll --environment-id env_... --workdir /workspace
```

The worker long-polls Anthropic's work queue over an outbound connection and runs tool calls in `/workspace`. Sessions point at it through `environment_id=env_...`.

Two limits come with the shortcut. The toolset is fixed at `bash`, `read`, `write`, `edit`, `glob` and `grep`, so custom tools require the SDK worker. Memory stores are not mounted either: a session that attaches one runs, but the agent finds nothing there.